Helpers for audio, video, share and raw data form one notable part of the Zoom Meeting SDK API on iOS, and BO/webinar/AI companion interfaces form another. Two more areas concern how the API is structured: its delegate architecture is protocol-heavy, and `MobileRTCMeetingService` has category extensions. This four-item assessment comes from the iOS Reference Map in the Zoom plugin, a partner-built plugin for Claude held in the GitHub repository anthropics/knowledge-work-plugins.